**`match call.name`: dispatching tool calls in a Claude async tool loop**

`match call.name` is the Python statement with which Anthropic's async tools example routes each call in a Messages API response. The goal is a first result for every call. `run_tests`, `list_packages` and `wait` each have a case, with `wait` answered slightly later. A name outside those three falls to the default case, which produces a `tool_result` marked as failed and quotes the name:

```python
{
    "type": "tool_result",
    "tool_use_id": call.id,
    "content": f"Unknown tool: {call.name}",
    "status": "failed",
}
```